**Goals of Anthropic's buying agent**

Anthropic's buying agent, a Claude-powered agent for inbound customers, was built with aims for both buyers and sellers, according to Carl Johnson, a sales development leader at Anthropic. For customers, the team wanted a knowledgeable answer to be available at any hour and in any language, and wanted people to be able to buy however they preferred, which often means without talking to a sales rep. For reps, the aim was to spend time on the conversations where they can change the trajectory of the outcome.